**What Anthropic handles in computer use and browser use**

*I thought Anthropic hosts the desktop and the browser that Claude controls. Is that outdated?*

Both tools are client-side in the Claude Messages API. With computer use (the `computer` toolset or tool), screenshots and files are captured and stored in your environment, not by Anthropic. With browser use (the `browser` toolset), Anthropic does not run the browser actions, and it doesn't retain page content beyond standard API handling.

Each is eligible for zero data retention (Legacy ZDR and the beta Enterprise Frontier Safeguards ZDR). HIPAA readiness separates them: computer use is eligible, while browser use is not covered, even though requests that include it are not blocked. Keep protected health information out of browser use if HIPAA readiness is enabled.